**Why the tool-result channel suits editable files, and how to clean it**

An application using the Claude API with a preserved-thinking model, such as Claude Opus 5.5, may load a `CLAUDE.md` that other people can edit. Unless the user would expect Claude to trust it, its text travels only in a `tool_result` block.

The application can write the call itself. It declares a file-reading tool on the first request, or adds one later in a system message, and its code answers Claude's calls to that tool. Following the next user message it appends an `assistant` message with a `tool_use` block and, directly afterwards, a `user` message whose `tool_result` has the matching `tool_use_id`. Both remain, and every revision of the file adds a fresh pair with a new `id`.

Suppose one revision turns out to contain injected instructions. The block survives because its `tool_use` needs a result, and only the content changes. This Python sketch assumes the text first appeared at message index `first`:

```python
for b in messages[first]["content"]:
    if b["type"] == "tool_result" and b["tool_use_id"] == bad_id:
        b["content"] = "Removed."

for m in messages[first + 1:]:
    if m["role"] == "assistant" and isinstance(m["content"], list):
        m["content"] = [b for b in m["content"]
                        if b["type"] not in ("thinking", "redacted_thinking")]
```

The second loop is needed because those blocks can echo the text and can't be read or edited. Text that sat in `system` or `tools` would require deleting all of them. Sending `"drop_block"` falls short, as the stored history would still contain the blocks. The conversation then proceeds without that reasoning.

Cleaning history reverses no actions. Later turns might already have acted on the injection, so review each tool call made since and undo what you need to.